**Preflight checklist: what to confirm before the first CMEK Admin API call**

An administrator on Claude Platform can add a customer-managed encryption key (CMEK) with the Admin API by creating an external key, validating it, and attaching it to a workspace. Work through this list before sending any of those requests. It does not apply to Claude Enterprise, Claude Platform on AWS, or Claude Models on Google Cloud (Anthropic managed), whose setup steps differ.

**Organization**

- [ ] CMEK has been turned on for the organization.
- [ ] The Compliance API is on.
- [ ] Anthropic has approved the organization for Access Transparency.

**Credential**

- [ ] You hold an access token whose scope is `org:admin`. Create, validate, and attach all depend on it.

**Key**

- [ ] The key already exists at your provider: AWS KMS, Google Cloud KMS, or Azure Key Vault. The create call registers a key that you made there beforehand.
- [ ] You kept the values that the provider's setup steps told you to copy. The create call asks for provider details such as an AWS key ARN, a Google Cloud key resource name, or an Azure vault URI, key name, and tenant ID.

**Workspace**

- [ ] The target workspace retains data.
- [ ] You have considered using a new workspace. That is the ideal choice, since anything already stored in a workspace stays under Anthropic's key after you attach yours.
- [ ] Everyone involved knows that attaching can't be reversed, and that deleting the key leaves Anthropic unable to recover the data it protects.